# Plan review: reusing an AWS account for two EFS buckets

A company with two Anthropic organizations drafted a plan for customer-owned storage, the Enterprise Frontier Safeguards (EFS, beta) option that keeps Sealed Safety Data in its own Amazon S3 bucket. The reviewer's comments follow each proposal.

**"Both organizations will use our existing platform account."** Allowed: one AWS account can hold several buckets, even for different Anthropic organizations. Other teams work there, though. Anyone in it who can create IAM roles, or who holds wide Amazon S3 and AWS KMS permissions, can read Transcripts and Safety Case files, delete files, and cut off Anthropic's access.

**"They'll share one bucket and one key, in one Terraform folder."** Rejected. Every organization needs its own bucket and its own KMS key, and every bucket needs its own Terraform folder (or its own stack with CloudFormation).

**"One organization can borrow the bucket we use for EFS on Amazon Bedrock."** Rejected. The Claude Platform storage bucket must not double as the Bedrock one.

**"The workspace's customer-managed key covers encryption."** No. The bucket's KMS key is its default encryption key, encrypting what Anthropic writes, and it is distinct from the key attached to a workspace.

**"We'll start in `eu-west-1` and move later."** That region is supported, along with `us-east-1` (recommended), `us-east-2`, `us-west-2`, `eu-central-1`, `ap-northeast-1` and `ap-southeast-2`, and the key goes in a supported region with the bucket. A bucket's region is permanent, so decide now. It controls where objects are stored, not where model inference runs or where Anthropic processes the data.